**I'm new to this and building an iPhone app that uses App Attest to call Claude. Can it use Claude Opus 5.6, and is there anything I should know before I ship?**

It can. As of January 5, 2027, iOS and macOS apps that use App Attest are able to call Claude Opus 5.6 as well as Claude Fable models. The point to know before shipping concerns data retention: these models require 30-day data retention. If your app calls Claude Opus 5.6 or a Claude Fable model, go through your App Store privacy details and check them with that requirement in mind. The same check applies to a Mac version of the app that uses one of these models.